**We have a monorepo and everyone works in `services/api`. Can sessions on our Claude Code self-hosted runner begin there, and will that change which settings load?**

On Claude Code v2.1.330 or later, use `--start-dir <owner>/<repo>=<folder>`. Claude starts work in `<folder>` when `<owner>/<repo>` is the session's first repository:

```bash
claude self-hosted-runner --start-dir acme/web=services/api
```

Settings, hooks and MCP servers load as they do without the flag, so it doesn't alter that behavior. You can repeat the flag to map several repositories, or list comma-separated entries in `SELF_HOSTED_RUNNER_START_DIR`. It is unset by default. The runner executes Claude Code cloud sessions on your own hosts as part of self-hosted environments, in public beta on Team and Enterprise plans.